**Q: My analysis subagent returns ten vague suggestions after each eval run of our Claude app. What should I be asking it for?**

Ask for one behavior and one diff. In eval hill-climbing, the analyzer subagent should find the train cases doing worst on the target metric, plus a couple doing best for contrast. From those it names the single behavior that most often costs the metric.

It then proposes one concrete change as a unified diff. The diff may touch several places, but every hunk must serve that behavior. Have it also state how many cases show the behavior and how much metric it costs. If even a full fix would land inside the noise floor (chance variation between runs), it should say so instead of proposing a change.